**What untrusted git reads need to get through**

For git reads without workspace trust to work on a Claude Code self-hosted runner after version 2.1.348 (December 15, 2026), the `GIT_*` variables and `PATH` had to be passed along, and `config`, `rev-parse` and `--exec-path` had to be permitted. This breaking change concerned operators who supply their own wrapper around the command, and the requirements fell on that custom `git` wrapper.